A bike-share operator schedules a Claude Fable 5 job that regenerates station maps from fresh data at 3 a.m. One run halts on "Shall I update the downtown map too?", a question no one will read until breakfast.

For autonomous pipelines like this, add a system reminder telling the model that nobody is available to answer:

```text
You are operating autonomously. The user is not watching in real time and cannot answer questions mid-task, so asking "Want me to…?" or "Shall I…?" will block the work. For reversible actions that follow from the original request, proceed without asking. Offering follow-ups after the task is done is fine; asking permission after already discussing with the user before doing the work is not.
```

The permission to proceed covers reversible actions that follow from the original request. Suggesting extras once the maps are finished remains allowed. Such pauses are rare on Claude Fable 5 and occur deep into long sessions.